**Q: We just lost a federal bid. Someone told me we can ask for a debrief and see how we were scored. Is that so, and is it worth the trouble?**

Yes on both counts, according to the grant-rfp-writer skill in Anthropic's Small Business plugin. Its `opportunity_sources.md` reference advises: "Take the debrief on federal losses." It gives three points in support. The debrief is usually available on request, most small businesses skip it, and it is the only place the actual scoring becomes visible. "Usually" means it is not guaranteed in every case. The skill's pipeline record also has a spot for it: an opportunity in the Lost state is kept with the debrief if one was taken.